**Q: Do group and org-wide plugin settings stack, with the stricter one winning? If so, I can leave the pilot team's setting in place after launch.**

They don't stack. In the Claude Enterprise Plugins API, a group's installation setting replaces the organization-wide value for that group's members. Suppose the pilot team was given `available` and you then set the organization to `required`: those members stay on `available` for as long as the group setting exists.

End a pilot in two steps. Set the organization-wide value first, then delete the group's setting so the group follows the organization again:

```
DELETE /v1/organizations/plugins/{plugin_id}/installation_settings/{target}
```

Use the group's ID as `{target}`. `DELETE` endpoints accept the `write:plugins` scope.